A CI job or Docker image that is still set to Python 3.9 is too old for the 1.x line of the Claude API's Python client library. The interpreter requirement was one of the few things that changed between the last 0.x release and 1.x. Anyone moving a project across that boundary needs Python 3.10 or later, because 3.10 is the minimum version that `anthropic` 1.x supports.